**Q: I administer Claude Code for our engineering group. Can I stop developers from using auto mode, and couldn't they just get around it with a command-line flag?**

You can block it, and the flag won't bring it back. Set `disableAutoMode` to `"disable"` in managed settings; the full key is `permissions.disableAutoMode`. Auto mode is the permission mode in which a classifier model, rather than the developer, reviews Claude's actions before they run.

The setting has two effects. First, `auto` is removed from the `Shift+Tab` cycle that developers use to switch permission modes in the CLI. Second, a session started with `--permission-mode auto` starts in Manual mode instead, where Claude Code asks before most actions that edit files, run shell commands, or reach the network.